An essay-feedback tool grades single submissions live and whole classes overnight in bulk. Its design notes require low randomness for both, the model is `claude-sonnet-4-6`, and the code sends API version `2023-06-01`. Those three conditions (an accepting model, a real dependence, that API version) let `temperature` survive a move to the `anthropic` Python SDK 1.x, but each path carries it differently.

The live call uses `extra_body`, which is merged into the request JSON as-is:

```python
client.messages.create(..., model="claude-sonnet-4-6", extra_body={"temperature": 0.2})
```

The overnight job, built on `messages.batches.create()`, leaves `"temperature": 0.2` where it already sits, in each request's `params` dict. A type checker flags the key, and the SDK still forwards it at runtime. `top_p` and `top_k` follow the same pattern. On API version `2026-10-21`, every model rejects all three.